A Ruby developer maintains a newsletter-drafting tool that streams Claude's text into an editor. For the backup model that takes over after a refusal, he specified a few custom settings in the backup list. They take effect in his non-streaming tests, but in the live streaming editor they seem to vanish.

He is using client-side fallback, the beta Claude Platform SDK middleware that retries refused requests on listed fallback models. Each item in the list is called a fallback entry. During a stream, the Ruby SDK applies just two things from an entry, `model` and `speed`, and ignores its other settings. The TypeScript, C#, and Java SDKs behave the same way.

There are two ways around it. He can put the value on the request itself instead of on the entry, or he can turn off streaming for the request that needs the entry's settings.